An upgrade ticket at a furniture retailer reads: move the assembly-help chat from Claude Sonnet 5.5 to Claude Sonnet 5.6. The chat runs on Amazon Bedrock, and the SDK currently hands declined questions to a backup model. A tester asks whether that handoff survives the upgrade.

The handoff is client-side fallback, beta SDK middleware that retries a refused Messages API request on the next listed model. On Amazon Bedrock it covers eight models: Claude Fable 5.1, Mythos 5.1, Fable 5, Mythos 5, Opus 5.5, Opus 5, Sonnet 5.5, and Haiku 5.5. Claude Sonnet 5.6 is absent, and so are Claude Fable 5.2, Mythos 5.2, and Opus 5.6.

Those four models do appear on the separate list for Amazon Bedrock (bedrock-runtime). The retailer can stay on Claude Sonnet 5.5 on Amazon Bedrock, or use Amazon Bedrock (bedrock-runtime) for Claude Sonnet 5.6.